Devon hosts an online trivia night and wants an in-meeting scoreboard that highlights whoever is talking and notes which players send reactions.

Two Zoom Apps SDK events cover this, according to the events reference in the partner-built Zoom plugin's zoom-apps-sdk skill. `onActiveSpeakerChange` fires when the active speaker changes and provides `participantId` and `screenName`. `onReaction` fires when a participant sends a reaction and provides `participantId` and `reaction`. Both include `participantId`, and the speaker event also supplies the name that Devon can display.

```javascript
zoomSdk.addEventListener('onActiveSpeakerChange', (event) => {
  const { participantId, screenName } = event;
});

zoomSdk.addEventListener('onReaction', (event) => {
  const { participantId, reaction } = event;
});
```

Devon lists both event names in the `capabilities` array of `zoomSdk.config()` and registers these listeners only after that call succeeds.